A team that reads security control results on a schedule might wonder whether each fresh evaluation could terminate an attestation, such as one shown with `"state": "in_force"`. It cannot, because ending attestations is not a side effect of the request. That holds for calls to the Security posture endpoint in the Compliance API, `GET /v1/compliance/organizations/{organization_id}/security_posture`, which reports attestations in each control's `attestation` field.